At a family office, the chief of staff likes what Anthropic's financial services plugins produce in Claude, but she rewrites every draft. The office uses its own names for deal stages, its own order of analysis and a data vendor of its own choosing.

The plugins are designed as starting points, so the fix is to customize them. She has two routes: ask Claude to customize a plugin for the firm, or edit the plugin files in the office's own copy of the GitHub repository. The changes that fit her case are:

- Add the firm's terminology, processes and formatting standards to the skill files.
- Swap or add MCP connectors, the links to data providers, so they point at the office's specific providers.
- Adjust the workflow instructions to reflect how the team does analysis.

When Claude makes the changes, she selects Save plugin on the resulting file card.